**For the k12-teacher-skills CLA, one company only "controls" another if it owns more than half the shares. True?**

No. The Individual Contributor License Agreement (CLA) v2.2 for Anthropic's k12-teacher-skills project defines "control" in three alternative ways, and any one of them is enough:

1. The power, direct or indirect, to cause the direction or management of the entity, whether by contract or otherwise.
2. Ownership of fifty percent (50%) or more of the outstanding shares.
3. Beneficial ownership of the entity.

Exactly 50% therefore meets the share test, and control can also exist through a contract rather than through share ownership. The term matters because a contributing entity and the entities that control it, are controlled by it, or are under common control with it are treated as a single Contributor.